**The federation rule for our MCP tunnel is scoped to `org:manage_tunnels`, which is what we set up for Helm chart 1.x. That carries over to 2.0.0 unchanged, correct?**

It should be changed. Moving Anthropic's MCP tunnel chart from 1.x to 2.0.0 calls for updating the rule's scope from `org:manage_tunnels` to `workspace:manage_tunnels`. This is the Workload Identity Federation rule behind programmatic access, the mode in which the chart's setup component authenticates to the Tunnels API. You make the edit in the Claude Console.

The same upgrade has a `values.yaml` edit too: before upgrading, move the `tnl_...` tunnel ID to `tunnel.id` and remove `api.wif.tunnelId`. MCP tunnels on Claude Platform are in research preview.